Owen runs an agent in a repository where some config files are symlinks to a shared directory. After rolling back a session, he saw that the agent's new files were gone and its edits were reverted, except on the linked configs.

That matches how file checkpointing works in the Claude Agent SDK. On a rewind to a checkpoint (a prompt that started a turn) with `rewindFiles()` in TypeScript or `rewind_files()` in Python, Claude Code deletes the files it created and restores the files it modified to their content at that point. It skips some files: symlinks, hard links, files whose parent directory now resolves to another location, and files whose backup it can't read safely.

`RewindFilesResult` counts skips of these kinds in its `skippedLinks` field, which tells Owen how many files were left as they were. Skipping requires Claude Code v2.1.216 or later.